**Showing each workspace's share of the organization limit**

*I'd like a report saying "this Claude workspace gets 25% of the org's requests per minute." Does the workspace rate limits listing have what I need?*

Yes. Every item in an entry's `limits` has `type`, `value`, `org_limit` and `source`:

```json
{
  "type": "requests_per_minute",
  "value": 1000,
  "org_limit": 4000,
  "source": { "type": "workspace" }
}
```

Divide `value` by `org_limit`. A `source` of `{"type": "workspace"}` identifies an override stored on the workspace, so those rows carry the interesting ratios. Rows with `{"type": "organization"}`, returned when you pass `include_inherited=true` to the Rate Limits API, are inherited, and their `value` always equals `org_limit`. Guard the division: `org_limit` is `null` when the organization has no configured limit for that limiter type.